**We paste the same long grading criteria into dozens of Claude Managed Agents sessions. Can we store them once and point to them?**

Yes. The `rubric` field of the `user.define_outcome` event in Managed Agents (beta) accepts two shapes, inline text or an uploaded file:

```python
# inline
{"type": "text", "content": RUBRIC_MD}

# uploaded file
{"type": "file", "file_id": rubric.id}
```

With the Python SDK, upload the rubric once using `client.files.upload(...)`, keep the result (called `rubric` above), and reference its ID from every session that needs it. In either shape the rubric is Markdown with explicit criteria that can each be graded independently. The field is required, so every outcome must include one of the two forms.